`anthropic_skill` is the one name without the `anthropic_beta_` prefix among these eight Managed Agents resource types in Anthropic's Terraform provider. The seven prefixed types are `anthropic_beta_agent`, `anthropic_beta_environment`, `anthropic_beta_vault`, `anthropic_beta_vault_credential`, `anthropic_beta_memory_store`, `anthropic_beta_memory` and `anthropic_beta_deployment`. The eight are not the full set: the Terraform Registry lists the remaining types along with the data sources. The provider as a whole is in beta, so breaking changes are expected.